**Where does the mcpdo daemon keep its socket and log, and can I move them?**

They live in the directory named by `MCP_INSPECTOR_DAEMON_DIR`, which holds the `mcpdod` daemon's socket, lock, token and log. If you don't set the variable, it defaults to `MCP_STORAGE_DIR` when that is set, and to `~/.mcp-inspector` otherwise. Set it to choose another location. `mcpdo private` also sets it when it gives a shell a separate daemon. This variable is an addition for the experimental `mcpdo` client, which also reads the same catalog, storage and secret-store environment variables as the other MCP Inspector clients.